**Does Claude Code only work with a direct Anthropic subscription?**

*I was told Claude Code has one way to log in, and that the backend makes no practical difference anyway.*

Both parts of that are mistaken. Claude Code can reach Claude through five API providers: Claude for Teams / Enterprise, Claude Console, Amazon Bedrock, Google Cloud's Agent Platform, and Microsoft Foundry. Which one you pick has real consequences for an organization. It determines how usage is billed, how developers authenticate, which compliance posture the deployment inherits, and which Claude Code features your developers are able to use. That is why choosing the provider is the first decision when deploying Claude Code for an organization.